The Activity Feed on Claude Platform stays under Anthropic's key by design, as do audit logs and telemetry network traffic such as OpenTelemetry. Customer-managed encryption keys (CMEK) don't apply to them. The stated reason is that the customer can then maintain compliance even at a time when its own key can't be used.